**Q: Curious about something: when skill-creator grades a check that code could verify, is Claude supposed to just read the output and judge it, or do something else?**

It is supposed to write a script and run it. The skill-creator skill from Anthropic's claude-plugins-official repository says that for assertions that can be checked programmatically, Claude should use a script "rather than eyeballing it". Assertions are the quantitative checks that each test run's outputs are graded against. The skill gives three reasons for preferring scripts: they are faster, they are more reliable, and they can be reused across iterations, the repeated rounds of testing and rewriting a skill. The advice covers only the assertions that can be verified programmatically.